**A usage counter stuck at zero**

A crossword construction service counts how often Claude runs code while filling grids. The counter looks for calls named `code_execution`, the name declared in the request, and reports none, although grids are clearly being computed.

One `code_execution` entry in `tools` automatically gives Claude two sub-tools, and the response's `server_tool_use` blocks (the records of what Claude ran) carry those names:

- `bash_code_execution` runs shell commands.
- `text_editor_code_execution` views, creates, and edits files, including writing code.

The counter should match on these names. For a Messages API `response` in the Python SDK:

```python
shell_calls = file_calls = 0
for item in response.content:
    if item.type == "server_tool_use":
        if item.name == "bash_code_execution":
            shell_calls += 1
        elif item.name == "text_editor_code_execution":
            file_calls += 1
```

The request needs no separate declaration for either sub-tool.